**Does the MakeBox plugin for Horoshop only deal with orders? That's what I assumed from the name "Store Manager".**

No, orders are one part of a wider scope. According to its Claude marketplace listing, Store Manager for Horoshop by MakeBox covers orders, statuses, payments and tracking numbers (ТТН), and it also covers products, prices, discounts, sales and stock. Beyond those, the listing names price list import, sales reports and catalog audit. The last area is content: product descriptions with SEO, in Ukrainian and Russian. All of this is handled from chat for a Horoshop (Хорошоп) online store, and the listing says the seller approves every change.